`additionalProperties` and `title` are examples of JSON Schema keywords that MCP servers commonly emit and that Claude Managed Agents (beta) accepts in a custom tool's `input_schema`. They do not have to be stripped out. Because the SDK's client-side MCP helpers also keep the server's names and descriptions, most MCP tools can be declared without edits. Exceptions include schemas with `$ref` or with top-level `oneOf`, `anyOf`, or `allOf`. This schema passes unchanged:

```json
{
  "type": "object",
  "title": "StockQuery",
  "properties": {
    "sku": { "type": "string", "title": "Sku" }
  },
  "required": ["sku"],
  "additionalProperties": false
}
```